**Questions before running the MongoDB Atlas fraud-review notebook**

The Claude Cookbook notebook published June 22, 2026 connects MongoDB Atlas to Claude Managed Agents from Python, using the Anthropic SDK's beta surface.

**Is an API key the only way to authenticate to Anthropic?**
No. An API key (`ANTHROPIC_API_KEY`), an auth token (`ANTHROPIC_AUTH_TOKEN`) or a profile (`ANTHROPIC_PROFILE`) all work, and the `ant` CLI's workload-identity federation is one example of a profile. When none of the three is present, the notebook warns without stopping and lets the SDK or `ant` CLI resolve credentials for `Anthropic()`.

**Why does the setup change a logger level?**
Setting `ANTHROPIC_API_KEY` makes the Anthropic Python SDK log, once, that the key shadows profile/federation auto-discovery. Nothing is wrong, and this line hides the message:

```python
logging.getLogger("anthropic.lib.credentials._auth").setLevel(logging.ERROR)
```

**Why is `claude-agent-sdk` not used?**
The Claude Agent SDK is a different product. As a library, it runs the agent loop in your process and on your infrastructure, while Managed Agents runs the loop and sandbox on Anthropic's side. The two complement each other: you can prototype locally with the Agent SDK and run production on Managed Agents.

**How does the agent reach MongoDB?**
Three wirings are described, and the notebook recommends and uses Path A, a host-side custom tool that your application executes. Path A is the lightest of the three and keeps the credential fully host-side. The aim is that the MongoDB credential never appears in the agent context, in a cloud sandbox's environment, or in a file the agent can read.